To find out which usage tier they are on, or what rate limits apply to them at the moment, a Claude API customer should open the Claude Console. Both can be viewed there. Checking the current limits is useful before asking for an increase, because a request for higher limits requires usage of 50% or more of those limits.